**`always_ask` and approvals under Managed Agents async tools**

`always_ask` belongs on the tool that actually performs a guarded action when a Claude Managed Agents session has async tools, the creation-time setting that lets the agent keep working while calls run. In such a session an approval holds one call and nothing more. The agent's other work proceeds while that call waits for a decision. A separate custom tool whose job is to ask a person does not pause that work either. The alternative to `always_ask` is checking the approval inside your own code, at the place that carries out the action.